**Isn't Claude just a next-word predictor trained on raw text, like any pretrained language model?**

That describes only the pretrained stage. A reference answer (the expected response used for grading) in the evaluation of the Claude Cookbook's Retrieval Augmented Generation guide, published July 2, 2024, in the Claude 3 era, separated the two. Pretrained large language models (LLMs) are trained on raw text for next-word prediction, and they need more prompt engineering to be useful.

Claude undergoes additional RLHF (reinforcement learning from human feedback) training. Its purpose is to make Claude more helpful, honest and capable at various tasks. The practical difference is that Claude is better at following instructions directly than a model that has only been pretrained.